**Checking managed Auto mode entries from the terminal**

After deploying `autoMode` rules for the Auto mode safety classifier in Claude Code managed settings, an administrator can verify that the Claude Code CLI sees them. The output shows the deployed entries mixed with the built-in rules and whatever the user added in `~/.claude/settings.json`. Entries that Claude Desktop on 3P contributes to tasks and local Code sessions won't appear. On a device with the CLI installed, the terminal command is:

```bash
claude auto-mode config
```